# Design note: testing the plugins in a marketplace folder with Claude Code

A team that runs its own plugin marketplace gives teammates a simple routine: add the marketplace once, install a plugin by name, and receive updates afterward. The maintainers have a separate need, which is running all the plugins from their working copy. Claude Code's `--plugin-dir` flag covers this, because it can take a folder that holds several plugins.

```text
plugins/.claude-plugin/marketplace.json
plugins/lint-helper/.claude-plugin/plugin.json
plugins/release-notes/.claude-plugin/plugin.json
plugins/docs/README.md
```

```bash
claude --plugin-dir ./plugins
```

**Basic rule, v2.1.265 or later.** A folder with no `.claude-plugin/` directory and no plugin components at its top level counts as a folder of plugins.

**Extension, v2.1.281 or later.** The folder may keep a `.claude-plugin/marketplace.json` beside its plugin folders, as the layout above does. The plugin folders still load, provided that this top-level `.claude-plugin/` directory contains no `plugin.json`.

**What loads.** Claude Code looks at immediate subfolders. One loads as its own plugin when it has a `.claude-plugin/plugin.json` manifest and its name doesn't begin with `.`. Here `lint-helper` and `release-notes` load, while `docs` is passed over with no error. That silence means a missing plugin calls for a look at its subfolder's name and manifest.

**What this test doesn't cover.** Claude Code never reads `marketplace.json` when loading this way, so it installs nothing and enables nothing from that file. A successful session shows that the plugin folders load, and says nothing about the contents of the marketplace file.